Claude Meetings, the beta that Anthropic announced on November 12, 2026, lets a team put questions to Claude during a video call. People can ask out loud or type in the chat. Claude's default is to answer in writing, and an answer that it posts in the call's chat is visible to everyone on the call.